A support engineer named Tomasz is reading through a transcript of browser actions from the Claude beta Messages API. One page load surprises him, and he wants to know who asked for it: the model itself, or some other tool working for the model.

The answer sits in the `caller` field of the tool use block. A tool use block is the record of one tool call, and the blocks for the `browser` toolset, such as `BetaBrowserNavigateToolUseBlock` or `BetaBrowserNewTabToolUseBlock`, may include `caller`, whose type is `BetaToolUseCaller`. The API reference describes it as "Which party invoked the tool call: the model directly, or a server tool on its behalf."

Since `caller` is optional, Tomasz's log viewer has to cope with blocks that lack it, and it should check for the field before reading it.